**Removing a member on the Members page or through SCIM**

The **Members** page, at claude.ai under **Organization settings > Members**, is where an admin removes someone to offboard them from a Claude organization. Removal ends all of the member's sign-ins, including Claude Code sign-ins on remote machines from Claude Desktop's SSH sessions. When the organization's identity provider manages membership through SCIM, make the removal in the identity provider instead. There, delete the person, deactivate them, or take them out of every group that is mapped to a role.